**Why breakdown diagnosis starts with evidence gathering**

Claude for Manufacturing is an Anthropic plugin in the GitHub repository anthropics/claude-plugins-official, published as a reference implementation that is not actively maintained. One of its skills, breakdown-diagnosis, helps work out why a machine has stopped. The skill's reference file, `evidence-sources.md`, begins from a claim about MTTR (mean time to repair): its largest component is usually not the repair but the diagnosis, meaning the work of finding out what is actually wrong. Each minute of diagnosis is a minute in which the plant is not producing.

Five kinds of evidence feed the skill, ranked by value:

1. Free-text close-out notes
2. The sensor window
3. Maintenance history
4. Photos
5. The manufacturer's manual

A technician standing at a stopped machine, the file observes, has all five available and time to assemble none of them. The skill exists to fill that gap.

Close-out notes are the prose a technician writes when closing a maintenance work order, and the file calls them the highest-value input in the plugin. Its example is *"Bearing was hot, replaced, coupling was misaligned again."* One sentence holds a diagnosis, a repair and a recurring root cause that nobody has acted on. The file argues that such notes come from the person with hands on the machine, are the most honest record in the plant, and have never been aggregated.

Second in rank is the sensor window, a configurable period before the failure pulled from the historian, the system that logs temperature, vibration, pressure and spindle load at high frequency. The skill looks for excursions, trends and step changes, not only threshold breaches. A vibration reading that climbs steadily for six hours and never crosses its alarm limit is a bearing failing in plain sight, yet a threshold check reports nothing.